**A Timeline of Optimization and Reporting in the Marketing Plugin's performance-report Skill**

The performance-report skill in Anthropic's Marketing plugin lays out a continuous optimization cadence with five intervals.

- **Daily.** Paid campaigns are monitored for budget pacing, anomalies and disapproved ads.
- **Weekly.** The team reviews channel performance, pauses underperformers and scales winners.
- **Bi-weekly.** Ad creative is refreshed, and new variants are tested.
- **Monthly.** A full performance review takes place, new optimization opportunities are identified, and forecasts are updated.
- **Quarterly.** A strategic review covers channel mix, budget allocation and targeting strategy.

A user who wants a written report along the way can run the `/performance-report` command, and the skill gives instructions for two further moments.

**While the report is written.** Claude is told to present data in tables and to bold key numbers and trends. The executive summary is to stay concise enough to forward to leadership. A "detailed appendix" section for granular data is to be included if the user provided a lot of metrics.

**Once the report is delivered.** The skill instructs Claude to ask "Would you like me to:" and then list four options:

1. "Create a slide-ready summary of these results?"
2. "Draft a stakeholder email with the key takeaways?"
3. "Dive deeper into any specific metric or channel?"
4. "Set up a reporting template you can reuse next period?"